An item with 4 days of stock on the shelf and a pallet landing Thursday is not about to stock out, and marking it urgent trains the owner to disregard the urgent list. Units already on order are therefore added to stock on hand before dividing by the sales rate. The divisor is `stockout_velocity`, whichever is higher of the 7-day and 28-day rates. Anthropic's inventory-planner skill, in the small-business plugin, writes the calculation this way:

```
days_of_cover = (stock_on_hand + units_on_order) ÷ stockout_velocity
```